**Five misconceptions about EFS eligibility**

Each belief below about Enterprise Frontier Safeguards (EFS), which is in beta, is wrong.

**"If the Verification Portal accepts the form, we qualify."** Anthropic's application site can accept a submission from an organization that is unable to use what it asks for. The limits need checking beforehand. HIPAA readiness is one of them: with it turned on, an organization can't get EFS.

**"Approval lets us pass EFS along to customers."** EFS serves the organization's internal use only. Offering it to customers takes Anthropic's approval for that purpose.

**"A Business Associate Agreement (BAA) removes the health data restriction."** It doesn't. On Claude Platform, Claude Platform on AWS, and Claude Models on Google Cloud (Anthropic managed), accepting the terms grants EFS solely to organizations that process no protected health information (PHI), BAA or no BAA. A company with a BAA also can't currently get EFS on Claude Models on Google Cloud (Google managed) or on Amazon Bedrock.

**"With a BAA and Legacy Zero Data Retention (ZDR), we can declare the existing organization PHI-free."** A company holding both uses EFS in a new organization. It should give no confirmation that the current organization is free of PHI, whether in the Verification Portal or through its account team.

**"EFS stacks with every other Anthropic program."** Some Anthropic access programs can't be combined with it. The Cyber Verification Program is one that can. The way to handle this is to tell the Anthropic account team or Anthropic support which programs the company's organizations use.